Each Monday, a mobile developer named Tomás picks up the Claude Code conversation he left on Friday. He wants the bar under his prompt to show the current branch the moment he resumes, and he had considered sending a throwaway message just to make it appear.

The throwaway message is unnecessary. The bar is Claude Code's status line, drawn from the output of a script named in the `statusLine` setting. Claude Code runs that script once when a session starts, and resuming a session counts as a start, so his branch shows up as soon as the conversation reopens.

From then on the script does not run continuously. Claude Code re-runs it on update triggers, such as a new assistant message arriving or `/compact` finishing. Between triggers, the bar keeps showing what the last run printed.